Fatima's nightly job runs Claude Code with `-p`, and nobody is awake when it does. The next morning her dashboard claims that a user approved and rejected several tool calls.

No person answered anything. Claude Code's OpenTelemetry event `claude_code.tool_decision` has a `source` attribute for the origin of each permission decision, and automatic decisions normally report `"config"`. In Agent SDK and non-interactive `-p` sessions, however, a call that matches a saved rule or session grant can emit a user value instead:

- `"user_permanent"` for an allow rule in personal settings
- `"user_temporary"` for a session grant
- `"user_reject"` for a deny rule in personal settings

For her unattended runs, Fatima should not treat these three values as proof that someone responded to a prompt. The personal settings used by the job are the place to look for matching allow and deny rules.